**`slack_channel_id` in `anthropic_beta_claude_tag_bundle_target`**

`slack_channel_id` is an optional String argument of the `anthropic_beta_claude_tag_bundle_target` resource in the Anthropic Terraform provider. It identifies the Slack channel that the Bundle is attached to, and its value starts with `slch_`. The value to supply is the channel object's `id`, not Slack's `channel_id`. In-place updates are not possible for this argument: changing it replaces the resource, which means Terraform destroys and re-creates it.

```terraform
slack_channel_id = "slch_01SvpyRQK3nN6eH9uhRA7n1q"
```